**What type should my params variable be when I call `outputConfig` with a class and turn off local validation? Claude Java SDK, Claude Opus 5.6.**

Declare it as `StructuredMessageCreateParams<T>`, with your schema class as `T`, even though the chain starts at `MessageCreateParams.builder()`. This structured outputs request uses a static `BookList` class:

```java
import com.anthropic.core.JsonSchemaLocalValidation;

static class BookList {
    public List<String> books;
}

void main() {
    StructuredMessageCreateParams<BookList> createParams = MessageCreateParams.builder()
        .model(Model.CLAUDE_OPUS_5_6)
        .maxTokens(2048)
        .outputConfig(BookList.class, JsonSchemaLocalValidation.NO)
        .addUserMessage("Name five well-known detective novels.")
        .build();
}
```

The second argument, `JsonSchemaLocalValidation.NO`, disables the SDK's local schema check. It is meant for compatibility issues, such as an outdated SDK rejecting a schema that the API accepts. The API still validates the schema remotely.